**Q: Why doesn't each Claude for Manufacturing skill just define its own output format? Separate contract files seem like extra overhead.**

The separation is deliberate. A handoff contract in Claude for Manufacturing defines the shape of data that one skill emits and another consumes, and each contract is kept as its own artifact in `shared/contracts/`, apart from both the producing skill and the consuming skill. The plugin's contracts README gives the reason: a contract owned by its producer drifts toward whatever the producer found convenient, and the consumer discovers the drift in production. So `downtime-record.md`, for instance, is a standalone file. It is not part of `breakdown-diagnosis`, which emits the record, or of `daily-production-report`, which reads it.